Beekeepers check a Go-powered hive companion for the outdoor temperature before opening their boxes. The forecast function cannot work without a place, can manage without a temperature scale, and understands only two scales. The developer has spelled out those rules in a long paragraph of the prompt.

Struct tags state them directly. In the Go SDK's tool runner (beta), which runs tools for Claude, the SDK generates a tool's JSON schema from the `jsonschema:` tags on its input struct. Writing `required` makes a parameter mandatory, and repeating `enum=` lists the values it may take:

```go
type GetWeatherInput struct {
	Location string `json:"location" jsonschema:"required,description=Place name"`
	Unit     string `json:"unit,omitempty" jsonschema:"enum=celsius,enum=fahrenheit,description=Temperature unit"`
}
```

`Location` must be supplied. `Unit` has no `required`, so it is optional, it carries `omitempty` in its `json:` tag, and its values are limited to `celsius` and `fahrenheit`.